**Q: Java SDK v3 for the Claude API has no `MessageParam.builder()`. How am I supposed to create a message?**

Use the factory method for the role: `ofUser`, `ofAssistant`, or `ofSystem`. In v3 (API version `2026-10-21`), `MessageParam` is a union of three role classes, `BetaMessageParam` changes likewise, and both `MessageParam.builder()` and `toBuilder()` were removed.

```java
// Before (v2)
MessageParam message = MessageParam.builder()
    .role(MessageParam.Role.USER)
    .content("Hello, Claude")
    .build();

// After (v3)
MessageParam message = MessageParam.ofUser("Hello, Claude");
```

Several calls survive untouched: `addUserMessage`, `addAssistantMessage`, and `addSystemMessage` given a `String`; `addMessage` given a `Message` or a `MessageParam`; and `Message.toParam()`.